Before saving anything, a chess coaching app tidies Claude's replies: it collapses whitespace, shortens long reasoning to a few lines, and discards fields that look like random characters. The cleaned version is what the app sends back after its move-evaluation tool has run.

That cleanup should not touch the thinking block. When thinking is enabled and tool results are posted to the Claude API, the request must include the entire thinking block that accompanied the tool request, unmodified and with its signature. The signature is the piece most easily mistaken for noise, yet it has a job: the API uses cryptographic signatures to verify that thinking blocks are authentic. The practical fix is to keep two copies. The app can display or archive a shortened version for students, while the original block, exactly as received, goes back to the API alongside the `tool_result`.